A freelance editor who likes to talk through ideas while walking the dog remembered that spoken conversations with Claude had felt limited to one model, with no way to look at her email. She wanted to know whether that had changed. It had: on July 23, 2026, Anthropic announced a beta update to Claude's voice mode, the feature for speaking with Claude aloud. The update did three things. It made voice mode run on Claude Opus and Claude Sonnet in addition to Claude Haiku, it let voice mode reach connected tools such as Gmail and Slack, and it added many more languages. To use the additional models or more than one connected tool, she needs a paid plan, since the Free plan covers Claude Haiku and a single tool.